HIPAA eligibility for Claude Managed Agents (beta) is listed as "Not eligible." The status belongs to the product as a whole and applies to all of its sub-features. Event deltas, which let a client render response text as a live preview during generation, are one of those sub-features and are not eligible either. The applicable endpoints are `/v1/agents`, `/v1/sessions`, and `/v1/environments`.